# How to adjust Claude Tag as a channel member

Claude Tag divides its settings among several places: an admin page for access and behavior, a usage page for spend limits, the Configure link in Slack, and personal connectors. Claude Managed Agents is a separate matter, configured on the Claude Platform. As an ordinary member of a Slack channel and of your Claude organization, you work with the following.

**Change the channel's instructions or automatic replies.** Find any reply from Claude in the channel and select **Configure** in its footer, or send `@Claude !configure` to get a link to the same page. The page governs that single channel: its instructions, and whether Claude replies when nobody @-mentions it. Members can edit these unless an admin has restricted editing, and channel managers can edit them for their assigned channels. Replies in DMs carry no Configure link.

**Choose your personal tools.** Go to **Your connectors** on your own claude.ai account, at `claude.ai/customize/connectors/yours`. You decide there which of your tools apply in one-to-one DMs with Claude and for your own tasks in a channel.

**Change channel memory or routines.** Talk to Claude in the channel, since that is how both are changed. Owners can review them on the **Activity** page, using its **Scheduled work** and **Memory** tabs. Editing or deleting memory entries is reserved for an Owner.